Running a text search across a screenplay-coverage tool's repository, a developer notices the string `files-api-2025-04-14` in the module that sends scripts to Claude. The colleague who wrote the module has moved to another team, and the developer's instinct is to delete the string and see what breaks.

A defined path exists. The string shows that the module is a Claude Files API integration built on `files-api-2025-04-14`, and integrations that use it have migration steps. Those steps appear on the Files API page itself:

```bash
curl https://platform.claude.com/docs/en/build-with-claude/files.md
```

The URL returns Markdown. The developer follows the steps there for each place where the string occurs. Since the same page describes upload, download, expiration (`expires_in_seconds`), referencing files in messages and supported types, it also serves for reviewing the module's other file calls.